**A created Zoom user who is not yet active**

A successful response to Zoom user creation does not always mean the account is active, since the user may still need to activate. The partner-built Zoom plugin's user-and-meeting-creation guide solves this either by creating the user with the `autoCreate` action or by waiting. Waiting can mean polling `GET /users/{userId}` until the status is "active" or listening for the `user.activated` webhook. The guide labels this situation "201 but pending".